**Finding out what an MCP server supports before sending requests**

A Model Context Protocol (MCP) client may want to choose a protocol version before it sends anything else, or to probe for backward compatibility on STDIO. One RPC serves both purposes, and it reports the server's identity, capabilities and supported protocol versions. That RPC is `server/discover`, which arrived with specification revision 2026-07-28 (SEP-2575). The obligation is uneven: implementing it is a MUST for servers, while using it is a MAY for clients.